**Q: Hi all, first project with Claude. I asked for a long essay and got about a third of one, with `max_tokens` as the stop reason. Did I break something?**

Nothing is broken. In the Claude Messages API, `stop_reason: "max_tokens"` means the output reached the `max_tokens` limit that your own request set, so the essay was cut off there. You have two remedies: raise `max_tokens`, or continue the response with another request. A Python SDK check looks like this:

```python
if response.stop_reason == "max_tokens":
    print("Response was cut off at token limit")
```

If you later add tools and the cutoff leaves an incomplete `tool_use` block, retry with a higher limit. With strict tools, retry with a higher limit after any `max_tokens` stop. Requests that enable Resumable Messages (beta) follow that feature's own procedure instead.